By the fortieth tool call, a Go service that reconciles a bakery's supplier deliveries is hauling a huge conversation around. The developer has been deleting the oldest messages by hand and hoping Claude didn't need them.

A built-in alternative exists in the Anthropic Go SDK's tool runner (`BetaToolRunner`, the beta automatic loop for tool use on the Claude API). Its `CompactBeforeNextTurn` method replaces the run's history with a summary. The call takes a compaction config, and the empty value is the form to pass:

```go
runner.CompactBeforeNextTurn(anthropic.BetaCompactionConfigUnionParam{})
```

In this line, `runner` is the tool runner created with `client.Beta.Messages.NewToolRunner`. One setup step is required: `anthropic.AnthropicBetaCompact2026_09_04` has to be listed in `Betas`. With both in place, the reconciliation continues from a summary of the earlier deliveries, and the home-made trimming code can be removed.